The "Dispatch is going away" card in Claude Desktop is where users copy or download their data from Dispatch, the retired Claude Cowork beta. To reach it, open Claude Desktop on the computer that was used with Dispatch and sign in to the same Claude account. Go to Settings > Desktop app, find the card, and click "Copy to project" or "Download files." Both options remain in that spot for at least 30 days after the user's notice appears, and the plan and organization restrictions determine which ones are available.